The Internal use only terms, the Commercial Terms of Service, and the Service Specific Terms are examples of the agreement with Anthropic under which an organization can have its stored Claude prompts and responses kept in its own cloud account. The offering that does this is in beta at present. Its name is Enterprise Frontier Safeguards, or EFS.